**`claude plugin marketplace` commands in Claude Code**

`claude plugin marketplace <subcommand>` is the family of shell commands that manages plugin marketplaces, the places Claude Code installs plugins from. Its subcommands add a marketplace, list the ones you have, refresh them, and remove them. Exit codes follow the same convention as the other `claude plugin` commands: `0` on success and `1` on failure. The `--scope` flag on these subcommands has no `-s` short form, so write it out in full.

```bash
claude plugin marketplace <subcommand>
```